**The Trello connector for Claude**

Trello appears in the Claude marketplace at claude.com/marketplace/plugins/trello, under the tagline "Get things done in Trello". The listing calls the integration both the Trello MCP server and the Trello connector, and it describes the purpose in one sentence: the server lets Claude interact with a user's Trello boards, cards and tasks using natural language. The stated benefit is that, once the connector is configured, a person can manage to-dos without having to switch between tabs.

On security, the listing makes two claims about the traffic between the two services. It says that all communication between Claude and Trello is encrypted for privacy, and that this communication is authenticated using security best practices.

The connector supplies Claude with 15 tools, which are the named operations it exposes. They fall into three groups by name. Eight are read tools, whose names begin with `trelloRead`. Six are write tools, whose names begin with `trelloWrite`. The remaining one is a search tool called `trelloSearch`.

The first use that the listing describes is capturing new ideas and organizing them into an actionable plan. Its example refers back to an earlier part of the conversation. A user who has been talking through a trip with Claude asks, "Create a Trello board for the Italy travel plan we just discussed." The request is phrased in ordinary language, and it asks Claude to turn the discussion into a board in Trello.